Getting breakout rooms running from the host side takes five steps, spread over two handlers, in one C++ example for the Zoom Windows Meeting SDK. Options are configured first and the rooms are created second. Third comes a wait for the `onCreateBOResponse` callback. Users are assigned fourth, and the rooms are started last. The first three steps sit in `OnCreatorRoleReceived` and the final two in `OnRoomsCreated`. This sequence is the Complete Workflow Example of the Zoom plugin's breakout rooms guide in the GitHub repository anthropics/knowledge-work-plugins.